Priya has built two small Model Context Protocol (MCP) servers by copying examples, and she now wants structured study that goes past the basics. She isn't sure whether to piece it together from blog posts or look for a single organized course.

Claude Academy has a course that fits: "Model Context Protocol: Advanced Topics". It consists of 11 lessons arranged in three sections. The first section is "Core MCP features", the second is "Transports and communication", and the last is "Assessment and next steps".

To find it, Priya goes to Claude Academy at academy.claude.com, opens Courses, and selects "Model Context Protocol: Advanced Topics". The three section headings show her where each subject sits, so she can plan her study around them.